**Q: How many tools does the Ramp Data MCP have, and how are they split?**

The Ramp Data MCP, which gives Claude users access to Ramp Data, provides nine tools in two groups. Six belong to Ramp Rate, the part of Ramp Data that covers vendor adoption, pricing, and switching trends, and their names begin with `ramp_rate_`. The other three belong to the AI Index, which covers how businesses are spending on AI, and their names begin with `ai_index_`. The prefix shows the group: `ramp_rate_compare_vendors` is one of the six Ramp Rate tools, and `ai_index_get_adoption` is one of the three AI Index tools.